The `github-actions` user is the identity behind comments that a workflow posts with its generated `GITHUB_TOKEN`, and that user cannot trigger subsequent GitHub Actions workflows. For the Claude Code GitHub Action (anthropics/claude-code-action), this means an @claude mention written by an automated workflow does not start Claude. The limit is a GitHub security feature that prevents infinite loops. Two workarounds exist: post the issue or PR comment with a Personal Access Token (PAT), which acts as a regular user, or post it with a separate app token of your own.